While Claude is still filling in a doc in Claude Docs, a bracketed line of text or an ellipsis (…) may stand where a section is yet to be written. That marker is called a placeholder, and the ellipsis form appears when it has no text so far. To remove one, select it and press Backspace. To start a line beneath it, select it and press Enter on Windows or Return on Mac.